**Q: Just joined a team and got Claude Code installed in my terminal. Nobody told me how we log in, and I don't know what kind of access the company has. What should I try?**

Try `/login` first, since it's the most common path and the default for most organizations. It applies when your access comes through a paid Claude plan. Start Claude Code:

```
claude
```

Then type this at its prompt:

```
/login
```

Approve the request in your browser, completing SSO (single sign-on) if you're prompted for it.

The right method depends on how your organization provisioned access, and some use an Anthropic Console API key, Amazon Bedrock or Google Vertex AI instead. Your administrator can tell you which one applies to you.